Surveyors using a land-mapping service want to see which files belong to one particular job that an agent worked on. The backend has that job's session ID and currently keeps a hand-maintained list of file names beside it.

Claude Managed Agents can produce that list itself. In the Ruby SDK, the beta method `client.beta.files.list` returns the files of one session when it receives two arguments: the session ID as `scope_id:`, and `betas: ["managed-agents-2026-04-01"]`. The file entries are found in the result's `.data`.

```ruby
files = client.beta.files.list(
  scope_id: "sesn_abc123",
  betas: ["managed-agents-2026-04-01"]
)
files.data.each { |f| puts f.id }
```

`"sesn_abc123"` stands for the real session ID. The keyword is `scope_id:`, even though its value identifies a session. Each entry's `id` can be handed to `client.beta.files.download`.